**Q: Any guardrails on purchase orders in StockPilot's reorder-policy skill?**

Its compliance rules set three. Any single purchase order (PO) over $10,000 needs a one-line rationale included with the PO, so that ops can copy it into the ERP. When more than five POs are placed in one task, Claude is told to end with a one-line total of committed spend. And a second PO must not be placed for a SKU that already has an open PO covering the need. The skill belongs to the StockPilot inventory-agent workshop from Code with Claude 2026, in Anthropic's `anthropics/cwc-workshops` repository.